**Since I built my agent through the Console website, I figured it's a finished product with no beta header involved. Am I wrong?**

That assumption doesn't hold. Agents built in the Claude Console are part of Claude Managed Agents, and both Managed Agents and the Console agent builder are in beta. The feature has one required beta header:

```
managed-agents-2026-04-01
```

Beta headers give access to experimental features and new model capabilities before they become part of the standard API. The beta status also shows up in the Python SDK, where sessions are started with `client.beta.sessions.create`. It applies on both supported platforms, the Claude API and Claude Platform on AWS, and the Console agent builder is in beta whichever supported model you choose.